Thirty days is how long Anthropic holds voice mode or dictation audio that a person chose to share from Claude for iOS or Android on a Free, Pro, Max, or Ultra plan. When those 30 days pass, access is removed and the audio is deleted from Anthropic's systems. Anyone who wants it gone sooner can act whenever they like, either by deleting their Claude account or by tapping "Delete shared recordings."